**Q: Our Claude accounts are provisioned through SCIM rather than by hand. Will I find those changes in the compliance activity feed, or only manual ones?**

SCIM provisioning has its own activity types in the Compliance API. A provisioned user is recorded as `scim_user_created`, a change to that user as `scim_user_updated`, and a deletion as `scim_user_deleted`. You can request all three together from the activities endpoint:

```
GET /v1/compliance/activities?activity_types[]=scim_user_created&activity_types[]=scim_user_updated&activity_types[]=scim_user_deleted
```

Results are paginated, and a page may be shorter than `limit` even when more exists, so keep going until `has_more` is `false`.